Developers who know how the first-party Claude API retains data already know the policy for Claude Platform on AWS, because the two are the same. An organization can also ask its Anthropic account representative to enable an arrangement that is offered on request and turned on for the organization. That arrangement is called Zero Data Retention, abbreviated ZDR.